# Code review: a Python cost estimator for a Claude Team plan

A finance analyst submitted this Python script to estimate January charges for a monthly Claude Team plan.

```python
cycle_start = 25 * 10            # 10 Standard seats, January 1
upgrade = 100 * 5                # 5 seats, Standard to Premium, January 15
print(cycle_start, upgrade)      # 250 500
```

**Line 1 is correct.** Ten Standard seats at $25 produce a $250 charge on January 1, the first day of this billing cycle.

**Line 2 overstates the upgrade.** Seat upgrades are prorated, which means they are scaled to the time remaining. On January 15, with 16 of January's 31 days left, the charge made that day is $258.06:

```python
cycle_start = 25 * 10
upgrade = round((100 * 5 * 16) / 31, 2)
print(cycle_start, upgrade)      # 250 258.06
```

**Label the output as pre-tax.** Neither number includes tax. The same holds for the "Projected total" on the organization's Billing page, so that figure can't serve as a check on an after-tax amount.

**Move the prices out of the formula.** The 25 and the 100 reflect monthly US prices, and Team prices and plans can change at Anthropic's discretion. They belong in inputs that someone can update.

**Don't reuse the month length for annual plans.** An annual Team plan is paid for the full year up front, and its seat upgrades are prorated on the days left in the subscription year. The 16 and 31 describe January on a monthly plan only.